A code-migration tool runs every job on the Claude API at `high` effort, although many jobs look easy and a test suite shows which ones succeeded. Effort is a per-request level that trades quality for cost and speed.

On long coding tasks, Anthropic found `medium` cost about 30% to 52% less than `high`, and `low` about two thirds less. Both ran faster. Scores fell by up to 34 points depending on the task and model; on one research agent the drop was 3.3 points.

Because this tool can detect failures, it can run jobs at lower effort and re-run only the failed ones at higher effort. In Anthropic's tests that cost about 40% less than running everything at `high`, with the same pass rate or a slightly better one. The latency price is a second attempt on the tasks that fail.